**What unlocks the four content-removal endpoints**

Permission to permanently erase claude.ai chats, files, project documents, and projects is decided at the moment a Claude Enterprise organization creates its Compliance Access Key (`sk-ant-api01-...`). Being able to list and download that content doesn't carry the permission with it, since retrieval comes from `read:compliance_user_data` and erasure is a separate grant. The scope that the Compliance API requires for Delete chat, Delete file, Delete project document, and Delete project is `delete:compliance_user_data`. Admin API keys (`sk-ant-admin01-...`) can't use these endpoints and receive 403 Forbidden.